**Q: Can our organization's marketplace allowlist stop Claude Code plugins that never came from a marketplace, like the ones in `.claude/skills/`?**

Yes. Two managed settings that restrict marketplace sources also govern skills-directory plugins, which are plugin folders in `~/.claude/skills/` or a project's `.claude/skills/`. Both settings refer to them through this entry:

```json
{ "source": "skills-dir" }
```

If a `strictKnownMarketplaces` allowlist is set and lacks that entry, Claude Code skips those plugin folders. If a `blockedMarketplaces` list includes that entry, it skips them as well. An allowlist that names only real marketplaces therefore shuts out skills-directory plugins.